**A teammate says "use the thread"**

Before writing code, find out which part of Claude Platform the work runs on, because the word has two meanings. If the project uses a Managed Agents session, the teammate is talking about a session thread, which lives inside that session and is reached through its own endpoints. If the project calls the Messages API directly and wants to send only new messages each turn, the feature in question is a different one, found nowhere but that API: message threads (beta).